Beatriz is a quality lead reviewing how her shop's engineers automate changes to a flange model. She wants to know what happens to each version in turn and whether anything checks that it rebuilt properly.

In the Claude for Manufacturing plugin, the design-space-explore skill applies each confirmed parameter set to the existing model in Autodesk Fusion. After each one, it verifies that the model regenerated without error. The sequence has four parts: open, save-as-new, apply, and an untouched-check. It is documented in `reference/adapt-prior-model.md`. If her shop also uses the plugin for quoting, Beatriz may already know it, because the `rfq-to-quote` skill uses the same mechanism to adapt a prior part's model. The base flange model is never modified, since each variant is a new document or a clearly named configuration of the base.